A volunteer for a charity's online fundraiser wants each speaker's video to carry a border and a small label with their name, without hiding their face.

The camera mode examples in the Zoom plugin of Anthropic's knowledge-work-plugins repository build such overlays on an HTML canvas and pass them to `zoomSdk.drawImage` as `imageData`. Camera mode is the Zoom Apps SDK feature for drawing on a user's own camera feed. The sample branded frame clears a 1280x720 canvas so the camera shows through the transparent center, then adds a semi-transparent bottom bar and a border:

```javascript
ctx.clearRect(0, 0, 1280, 720);
ctx.fillStyle = 'rgba(0, 0, 0, 0.7)';
ctx.fillRect(0, 660, 1280, 60);
ctx.strokeStyle = '#2d8cff';
ctx.lineWidth = 4;
ctx.strokeRect(2, 2, 1276, 716);
```

The sample name tag uses a small 300x80 canvas and is placed at chosen coordinates:

```javascript
await zoomSdk.drawImage({
  imageData: canvas.toDataURL(),
  x: 20, y: 620,
  width: 300, height: 80,
  zIndex: 2
});
```